Customers of a wedding-speech writer say that the drafts are too short and too formal. The developer tried turning up how hard Claude Fable 5.2 works, hoping for longer, warmer speeches. Requests became slower and used more tokens, but the drafts stayed about the same size.

That result matches what the `effort` level does. On Claude Fable 5.2, effort sets four things: how much the model thinks, how many tool calls it makes, how long a turn takes, and how many tokens it uses. It has little effect on the length of the assistant's responses.

Length and tone are changed through prompting. A system prompt line for new conversations could read:

```text
Write speeches of about 600 words in a warm, conversational voice.
```

Effort and the prompt should be tuned together, with both checked against sample speeches.